The prompt audit, which finds prompt text written for a different Claude model, was measured by Anthropic on a support-desk evaluation covering two migrations between earlier models. Moving from Claude Sonnet 4.6 to Claude Sonnet 5, audited prompts lowered the cost per ticket while accuracy held steady. Moving from Claude Opus 4.8 to Claude Opus 5, audited prompts did more: Claude Opus 5 cost less than it did with the unaudited prompts and was also more accurate, by a margin outside the noise.